Requiring two matching signals before calling a turn refused is a bug in Claude Managed Agents code. A refusal, which is a safety classifier's decline, may show in one field alone, so an AND condition lets some refused turns pass as normal ones. The right operator is OR, applied to `stop_reason.type` and `stop_details.type`. In JavaScript, with `stop_reason` and `stop_details` holding the turn's values:

```javascript
// Wrong: misses turns where only one field says "refusal"
const both = stop_reason.type === "refusal" && stop_details?.type === "refusal";

// Right
const refused = stop_reason.type === "refusal" || stop_details?.type === "refusal";
```